To find the Terraform type for a Claude Managed Agents object, start from the object. In the beta Anthropic provider, an agent is `anthropic_beta_agent` and its environment is `anthropic_beta_environment`. A vault maps to `anthropic_beta_vault`, with credentials in `anthropic_beta_vault_credential`. Memory uses `anthropic_beta_memory_store` and `anthropic_beta_memory`, while a deployment is `anthropic_beta_deployment`. A skill is `anthropic_skill`, with no `beta` in the name. Other types, and all data sources, appear on the Terraform Registry.